The regulatory footprint field in the practice profile template of Anthropic's `ai-governance-legal` plugin (claude-for-legal repository) is meant to list only what actually applies to the company. The template's examples are the EU AI Act, Colorado, BIPA, sector-specific rules, or contractual requirements only. The field sits in the Company profile section, which also records open regulatory matters and external commitments, meaning voluntary commitments, public AI principles and transparency reports, or none.